One small HTTP wrapper sends every Claude request for a fishing charter booking site. This month the developer plans two additions: letting Claude look up live conditions, and reusing the long boat-and-tackle guide between calls. He has started adding configuration slots for extra URLs and headers.

Those slots aren't needed. Over cURL, tool use and prompt caching both POST to the same Messages API address as a basic message, with the same three headers:

```bash
curl https://api.anthropic.com/v1/messages \
  -H "Content-Type: application/json" \
  -H "x-api-key: $ANTHROPIC_API_KEY" \
  -H "anthropic-version: 2026-10-21" \
  -d "$body"
```

What differs is the JSON in `$body`. A tool use request carries a `tools` array that defines functions Claude may call. A prompt-caching request carries a `cache_control` marker on the last block of the prompt's stable prefix.